**Q: One of our API keys belongs to a project we're pausing, and I'd like to switch it off for now without losing it. Does Anthropic's API have something like a pause button for keys?**

Yes. Anthropic's beta Organization API has a Disable API Key endpoint, which turns a key off until it is enabled again. Put the key's ID in place of `{api_key_id}`:

```
POST /v1/organizations/api_keys/{api_key_id}/disable
```

When the project resumes, the Enable API Key endpoint turns the disabled key back on:

```
POST /v1/organizations/api_keys/{api_key_id}/enable
```

Take care not to call the Revoke API Key endpoint, whose path ends in `/revoke`, for a pause. Revoking turns a key off for good and can't be undone, while a disabled key stays off only until you enable it.